**Get Bundle Target: 404 conditions**

Get Bundle Target, the beta Claude Tag endpoint of the Claude API that fetches one Bundle's attachment to a Slack channel or workspace, returns 404 in two stated cases. The first is that `target_id` identifies a Bundle Target belonging to another Bundle, not the one named by `bundle_id`. The second is that the Bundle Target was detached.